The design-critique skill, from the Design plugin in Anthropic's anthropics/knowledge-work-plugins repository, adds steps when certain connectors (links to outside tools) are connected. With a design tool connected, it tells Claude to pull the design directly from Figma, inspect components, tokens and layers, and compare the work against the existing design system for consistency. With a user feedback tool connected, it tells Claude to cross-reference design decisions with recent user feedback and support tickets.